Greenhouse sensor readings stream into a Rust daemon that an agritech hobbyist wrote. He now wants it to ask Claude for a daily growing summary through his Google Cloud project, and he is hunting for a separate Google-specific crate to add.

For Claude Models on Google Cloud (Anthropic managed), the Rust client is `google_cloud::Client`, and it is in beta. It comes from the `anthropic` crate with the `google-cloud` feature turned on. The setup also adds `tokio` with two features:

```bash
cargo add anthropic --features google-cloud
cargo add tokio --features macros,rt-multi-thread
```

The feature flag uses a hyphen, `google-cloud`, while the module path in code uses an underscore, `google_cloud`. The client resolves his Google credentials and builds the base URL from the project, location, and workspace ID. The daemon's identity needs `roles/claude.user` on the project and Application Default Credentials.